Replacing an environment key is the required response when a developer's worker has sent that key to `api.anthropic.com` in place of the self-hosted Claude Managed Agents server. One way this happens is that the developer counts on a profile flag for routing and leaves `ANTHROPIC_BASE_URL` unset. The flag has no effect here, since `ant beta:worker` commands disregard `--profile`. Once `ANTHROPIC_BASE_URL` holds the server's URL, those worker commands arrive at the server.